**I've got a Claude Tag channel read through Terraform, and `sources.enabled.slack_channel` has a `slack_channel_id`. Given the name, that's Slack's own `C...` ID, isn't it?**

It isn't. In the `anthropic_beta_claude_tag_slack_channel` data source of the Anthropic Terraform provider, the `slack_channel` source level carries a read-only `slack_channel_id` that holds the channel's identifier starting with `slch_`. This applies under `sources.enabled` and equally under `sources.environment_id`. The `sources` block says which settings level each setting's value comes from, and `slack_channel` is one of those levels. If you need the identifier that Slack assigns, which starts with `C` or `G`, read `slack.channel_id` in the data source's `slack` block instead.